**I'd love to keep chatting with my Managed Agents session while a long tool call is in progress. Is there a switch for that, and is it safe to just flip it on?**

The switch is async tools, in beta for Claude Managed Agents since December 9, 2026. With them, the agent can keep working and respond to your messages while its tool calls run. To turn them on, set the `async_tools` field to this value when you create the session:

```json
{"type": "enabled"}
```

Don't treat it as a drop-in toggle, though. Async tools change how your client answers tool calls, so review that part of your client against the async tools behavior before you enable them.